**Entity resolution in a Claude-built knowledge graph**

A knowledge graph stores entities as nodes and typed relations as edges. When the entities are extracted from several documents one at a time, the same real-world thing often arrives under several surface forms: "NASA" in one article and "National Aeronautics and Space Administration" in another, or "Neil Armstrong" here and "Armstrong" there. A graph built straight from those mentions scatters one concept over disconnected nodes. Entity resolution is the step that collapses the variants into one canonical node each.

The traditional method compares strings, using edit distance or Jaccard similarity on tokens, together with blocking rules. It copes with typos. It breaks down on aliases such as "Edwin Aldrin" and "Buzz Aldrin", two names for one astronaut.

The Claude Cookbook guide "Knowledge graph construction with Claude" (published March 23, 2026, in Python) takes another route. It asks Claude Sonnet (`claude-sonnet-5-5`) to cluster the entities, handling one entity type per call. Every name is sent with the one-line description written for it during extraction, and that description is the evidence for telling namesakes apart. "Armstrong — first person to walk on the Moon" and "Armstrong — jazz trumpeter" have an identical name and must stay separate.

The prompt places the entities inside `<entities>` tags, one `- name: description` line each, and sets four rules:

1. Every input name appears in the aliases list of exactly one cluster.
2. An entity that is distinct from all others gets a cluster with a single element.
3. The descriptions are used to avoid merging entities that only share a name.
4. The canonical name of a cluster is its most complete, unambiguous form.